**Can I share one enum between connector request statuses and Activity Feed decisions?**

Not without a mapping, because the two use different words for a refusal. The Connectors API gives a request's status as `pending`, `approved` or `denied`. The Activity Feed logs `admin_connector_request_resolved` with `decision` set to `dismissed` when either an Enterprise Admin API key or an owner denies a request, and `approved` when a key approves one. Its `resolved_count` field is the number of waiting members that the decision answered.

Block changes reuse those values: setting a block logs `dismissed`, and removing one on its own logs `approved` with a `resolved_count` of `0`.

The Connectors API, part of the Admin API, is a Claude Enterprise beta that organizations with HIPAA readiness enabled can't use.